Projects (beta) and Public projects are two separate capabilities in Claude Enterprise custom roles. Projects (beta) gives members the ability to use the new version of projects, where Claude coordinates work across threads; this new version can't be shared. Public projects gives members the ability to share projects with everyone in the organization. A custom role can grant or restrict each one.